**Q: Our API key belongs to a team workspace, not Default. Will the usual trace link for a Claude Managed Agents session still be correct if my Java service logs it?**

Not without one edit. A session's trace is at `https://platform.claude.com/workspaces/default/agents/sessions/` followed by the session ID, and the `default` segment applies only when the API key is in the Default workspace. For a key in any other workspace, replace `default` with that workspace's ID. Building the URL from a variable handles both cases:

```java
var workspace = "default"; // use your workspace ID if the key is not in Default
System.out.println("Trace: https://platform.claude.com/workspaces/" + workspace
    + "/agents/sessions/" + session.id());
```

`session` is the object returned by `client.beta().sessions().create(...)`.